A product designer reviewing a back-office assistant for a stationery shop wants to know what belongs in the figures display and what belongs in the written reply. The merchant agent's `performance-insights` skill, in Anthropic's anthropics/commerce-agents repository, draws that line. Figures are shown with the `present_metrics` tool, and each pick is a measure that a tool returned in the conversation, with its segment. A single date's value, a difference between two series and a projection belong in the text. The text also carries the comparison used and the one caveat that changes how to read the figures. When the movement traces to something operational, the skill says to "make the last chip the hand-off to the flow that acts on it." A projected month-end total for notebooks would therefore appear in the text, not as a pick.